**Works in staging, throws in the new production account**

*Same code, same role policy. Our Claude API federation is fine in the staging AWS account, but production gives `OutboundWebIdentityFederationDisabledException`. What did we miss?*

The production account has not had **Outbound web identity federation** enabled. That flag is set at the account level and is off by default, so turning it on in staging did nothing for production. Until it is on, calls to AWS STS `GetWebIdentityToken` fail with that exception. In the AWS console for production, open **IAM**, select **Account settings**, and enable it. You can also do it with Python and boto3:

```bash
python3 -c "import boto3; boto3.client('iam').enable_outbound_web_identity_federation()"
```

The STS issuer URL is also unique per AWS account, so production has its own URL to register with Anthropic.